**We enabled scanning last week, and people already had plenty of skills saved. When do those get checked, and does rolling back count?**

Each one is checked when its user next saves it. Skill scanning in Claude Desktop on third-party (3P) doesn't cover skills and plugins that users saved before you turned scanning on, so the existing ones remain unscanned until that next save. Rolling back doesn't count. When a user returns to an earlier version with **Roll back**, the app doesn't run a scan. A skill from before scanning was enabled can therefore stay unscanned for as long as the user doesn't save it again.